# Field comparison: three content blocks in the Claude beta Messages API

The `content` of a message sent to POST `/v1/messages` can be an array of typed blocks. Three of the beta block types serve different purposes and demand different fields.

| Block `type` | Purpose | Required besides `type` | Optional |
|---|---|---|---|
| `mcp_tool_result` | Result of an MCP (Model Context Protocol) tool call | `tool_use_id` | `content`, `is_error`, `cache_control` |
| `container_upload` | File to upload to the container | `file_id` | `cache_control` |
| `compaction` | Summary of previous context | none | `content`, `encrypted_content`, `signature`, `tool_changes`, `cache_control` |

To put a file in the container, send a `container_upload` block with the file's ID as a string. Files uploaded through this block are available in the container's input directory.

```json
{"type": "container_upload", "file_id": "<file id>"}
```

An MCP result is identified by its `tool_use_id` string. The boolean `is_error` and the `content` field can both be omitted.

```json
{"type": "mcp_tool_result", "tool_use_id": "<tool use id>", "content": "3 rows matched", "is_error": false}
```

Compaction blocks originate in responses, and callers should carry them into subsequent requests to maintain context across compaction boundaries. Although most of their fields are optional, values that were returned should be preserved: `encrypted_content` and `signature` go back verbatim, and `tool_changes` goes back unchanged. A null `content` signals a failed compaction that the server treats as a no-op, whereas an empty string is not allowed.

All three block types accept `cache_control`.